**How to gather the imports for a first Claude API class in Java**

A Java class that calls the Claude API on the non-beta path draws its types from a few packages of the Anthropic Java SDK. Working through them in order produces the import list.

1. **Confirm the SDK covers the job.** The Java SDK supports the Claude API, and it supports beta tool use with annotated classes. The Agent SDK is not yet available for Java, so a design that depends on it cannot be built in this language for now.

2. **Import the client.** The two client types are `AnthropicClient` and `AnthropicOkHttpClient`, and they come from `com.anthropic.client` and `com.anthropic.client.okhttp`.

3. **Import the request and response types.** For non-beta calls, `com.anthropic.models.messages` supplies `MessageCreateParams`, `Model`, `Message` and `StopReason`. The `StructuredMessage*` classes sit in the same package.

4. **Import the exceptions to be caught.** The SDK has typed exceptions, all kept in `com.anthropic.errors`. Examples are `AnthropicServiceException`, `RateLimitException` and `NotFoundException`.

The finished block looks like this:

```java
import com.anthropic.client.AnthropicClient;
import com.anthropic.client.okhttp.AnthropicOkHttpClient;

import com.anthropic.models.messages.Message;
import com.anthropic.models.messages.MessageCreateParams;
import com.anthropic.models.messages.Model;
import com.anthropic.models.messages.StopReason;

import com.anthropic.errors.AnthropicServiceException;
import com.anthropic.errors.NotFoundException;
import com.anthropic.errors.RateLimitException;
```

Note that the exceptions are under neither the `client` nor the `models` prefix. They have their own `errors` package directly below `com.anthropic`.